**Zero failures shown while our server logs errors**

*Our AI security server is throwing exceptions in its own logs, but the Inference hooks page in claude.ai shows no failures. Which one is wrong?*

Don't let the panel overrule your logs. Inference hooks, a Claude Enterprise feature, send prompts and tool calls to your AI security server for an allow or deny verdict, and the endpoint health area on the settings page summarizes how those calls are going. That summary is best-effort. When Anthropic can't read the underlying counters, the panel doesn't warn you that it's having trouble. It displays zero failures and no errors, which looks the same as a server working perfectly. A clean panel alone therefore doesn't prove that your server is healthy.